**Cowork sessions run in the cloud, so I can quit the desktop app and let Claude keep using its built-in browser, right?**

That won't work. The Claude Cowork session does run in the cloud, but the built-in browser lives in the Claude Desktop app, so Claude can use it only while Claude Desktop is open and online.

You don't have to stay at your desk, though. As long as the desktop app remains open and online, the built-in browser is also available in Cowork on web or mobile. You can start a task on desktop, walk away, and continue steering it from Claude on the web or Claude Mobile.